On Sunday night, a part-time evening student named Hal has two different needs. First he wants to see where he stands, and then he wants next week's days filled in. The `/law-student:study-plan` skill, part of the law-student plugin in Anthropic's claude-for-legal repository, handles these with separate flags.

```
/law-student:study-plan --status
/law-student:study-plan --update
```

`--status` is the overview: it shows what is on deck today or this week, the score trend, and what is slipping. `--update` changes the plan. It re-reads `session_history`, the record of completed sessions in `study-plan.yaml`, adjusts the weightings, and fills in the upcoming daily schedule. Hal needs that second step because the skill schedules only the first two weeks day by day when it builds a plan, and fills in later days as sessions are completed.